mcp-server-fhir (anthropics/healthcare) caches its connection, meaning the base URL plus the access token with a TTL of at most 1 hour, to `os.tmpdir()`. The cache file has mode 0600 and is ownership-checked, and it lets the connection survive the host respawning the stdio subprocess. The refresh token is held in memory only, with no OS keyring. As a result, a fresh SMART login is needed once per session or host where the access token has expired.